**An environment has no single owner agent**

An environment in Claude Managed Agents defines the sandbox where tools execute, including its type (`cloud` or `self_hosted`) and its networking. It is separate from the agent config, which holds tools, skills, model and system prompt. Environments are shared across agents, so one definition can serve many. Before creating an environment for a new agent, check whether a suitable one already exists.